Omar runs Claude Code sessions in the cloud with several connectors and one tool server of his own. He would like a restarted session to reuse what it already learned about the available tools.

The relevant setting is an environment variable:

```
MCP_DISCOVERY_CACHE=1
```

Claude Code 2.1.285 changed its behavior for cloud sessions. When it is set in the cloud environment's variables rather than in a settings file, connectors' tool lists are reused after a session restart. Other MCP servers, meaning those that aren't connectors, are no longer cached and connect at startup.

Omar should put the variable among his cloud environment's variables, since the changed behavior is tied to that location. His connectors' tool lists will then carry across a restart, while his own MCP server connects at startup.